**Q: We have a couple hundred repos on GitHub Enterprise Server. Do I really have to configure Claude Code in each one before my developers can use cloud sessions?**

No. On Team and Enterprise plans, an Owner connects the GitHub Enterprise Server (GHES) instance to Claude Code one time for the organization. From then on, developers can run cloud sessions and receive automated code reviews with no per-repository configuration. A developer starts a cloud session in either of two ways: from the terminal, or in the browser at claude.ai/code. The terminal command is:

```bash
claude --cloud
```

The admin side of the setup includes installing the GitHub App on the repositories or organizations that Claude should reach.